The quoting chain in Anthropic's Claude for Manufacturing plugin adapts to what a customer supplies. For a part close to one the plant already makes, it begins from the existing part's model, saved as a new document so the original is never touched. A 3D STEP file is read as it is instead of being rebuilt. Written specifications that come with no drawing produce only a budgetary estimate and never a firm quote.